A real-estate startup's founder taught Claude her listing format by uploading a zip file in claude.ai, and it works well there. When her developer calls Claude from the company's web app, the format is nowhere to be found.

The zip file holds a custom Agent Skill, a user-made package of instructions for Claude, and custom Skills do not sync across surfaces. One uploaded to claude.ai must be uploaded separately to the API. The reverse also holds: Skills uploaded through the API are not available on claude.ai. Claude Code Skills are filesystem-based and stand apart from both.

The fix is to manage a copy on each surface. The developer uploads the Skill through the Skills API (`/v1/skills` endpoints) for the web app. To use it in Claude Code too, he places its directory in `.claude/skills/` or `~/.claude/skills/`.